Kristy Crabtree, Global Lead of Technology for Programs at the International Rescue Committee (IRC), described a change in her organization's concerns during its Burkina Faso pilot of dashboards built with Claude: "We have traditionally always been worried about what if something doesn't work out. Now we have to worry about what if something does work." She told Anthropic that AI adoption will spread organically, which is what an organization wants, but that this also brings up new governance questions. The IRC is addressing them both centrally and within its local programs, she said.